**Signing in again usually fixes auth errors in Claude Code, but I've run /login three times and still get "Your account is on hold". What am I doing wrong, and can I get any work done today?**

Repeating the sign-in with the same account can't clear this message, because the hold is on the Claude account itself and not on the login. To address the hold, open https://claude.ai/restricted, where you can view its details or appeal it.

You can keep working in the meantime if you have a credential that the hold doesn't affect. Either run `/login` with another Claude account, or set an unaffected API key in the `ANTHROPIC_API_KEY` environment variable.